Line 15 does not exist in a nine-line note, so a request to add text after it has to fail. The reply below repeats the rejected number and states the allowed range. If the note itself were missing, your application would return `Error: The path {path} does not exist`, with the requested path filled in. These are the two recommended errors for the `insert` command of the Claude API memory tool.

```json
{
  "type": "tool_result",
  "tool_use_id": "toolu_01C4D5E6F7G8H9I0J1K2L3M4",
  "content": "Error: Invalid `insert_line` parameter: 15. It should be within the range of lines of the file: [0, 9]",
  "is_error": true
}
```